Where the web application comes from is one way to tell the two Claude Desktop deployment modes apart. If it is loaded from claude.ai, inference runs on the Anthropic API, and settings live in the admin console at claude.ai, the app is standard Claude Desktop. A web application that ships inside the desktop app, with settings supplied by a bootstrap server, the claude.ai admin console, or OS-native configuration that is either per-user or managed by mobile device management (MDM), marks Claude Desktop on third-party (3P).